So that Visual Studio can locate the headers a Zoom Video SDK for Windows project includes, three folders are added to its include path. They are the SDK header folder `$(SolutionDir)SDK\h`, its subfolder `$(SolutionDir)SDK\h\helpers`, and the jsoncpp folder `C:\vcpkg\packages\jsoncpp_x64-windows\include`. The Build Errors Guide in the Zoom plugin, part of Anthropic's knowledge-work-plugins repository, enters all three in the setting C/C++ → General → Additional Include Directories.